**Q: I assume the returns-analysis skill makes separate grids for IRR and for MOIC. How many tables do I end up with?**

The two measures share a grid. The returns-analysis skill in Anthropic's anthropics/financial-services repository puts both IRR (internal rate of return) and MOIC (multiple on invested capital) in every cell, in an "IRR / MOIC" format. It has Claude build four two-way sensitivity matrices, each with exit multiple as one axis. The first is entry multiple vs. exit multiple, and its template runs entry 7x–10x against exit 6x–10x. The second is EBITDA growth vs. exit multiple at fixed entry. The third is leverage vs. exit multiple at fixed entry and growth, and the fourth is hold period vs. exit multiple.